**Q: I've got my RTMS app configured. Which webhook event does the Zoom plugin's AI example wait for, and what does it pull from the payload?**

It waits for `meeting.rtms_started`. In the AI Integration guide of the Zoom plugin (partner-built folder of Anthropic's knowledge-work-plugins repository), the handler for RTMS, which provides real-time media access, reads `server_urls`, `stream_id` and `signature` from `req.body.payload`. It connects the AI pipeline to the first URL, `server_urls[0]`, passing the stream ID and signature. The HTTP 200 response is sent outside the `if` block, so other events get it too.

```javascript
app.post('/webhook', (req, res) => {
  if (req.body.event === 'meeting.rtms_started') {
    const { server_urls, stream_id, signature } = req.body.payload;
    
    // Start AI processing pipeline
    aiPipeline.connect({
      url: server_urls[0],
      streamId: stream_id,
      signature: signature
    });
  }
  res.status(200).send();
});
```